"View effective role," the option on Claude Enterprise plans that shows a member's combined access, appears only when two conditions are met. The member's role must be set to "Custom," and the member must have at least one custom role assigned through a group. Members with a built-in role, meaning User, Admin, Owner or Primary Owner, don't get the option. Their permissions come directly from that role, which leaves nothing to compute.